Request queuing means holding outgoing calls in a line and releasing them in turn. It is one of the suggested measures for Claude API 529 Overloaded errors (`overloaded_error`), along with spreading requests over time. Both supplement the basic fix, which is retrying with exponential backoff. A 529 arises from high API demand or from service capacity being reached.